**Sybill in the Claude Marketplace: An Overview**

Sybill is a plugin listed in the Claude marketplace on claude.com. It lets users ask AI about three subjects: their sales calls, their deals and their pipeline. The listing sums up the product in one phrase, calling Sybill "the context layer for your revenue org."

That phrase is explained by what the listing says Sybill does with sales information. Signals about customers are fragmented across calls, emails and the CRM (the customer relationship management system). According to the listing, Sybill unifies those signals into a single coherent picture, and Claude can then reason over that picture.

The listing also states what Claude's answers rest on. Once Sybill is connected to Claude, a user can ask anything about sales conversations, deals and pipeline, and the listing says the replies are grounded in four kinds of material:

1. Real call transcripts
2. AI-generated summaries
3. MEDDIC scores
4. CRM data

Read together, these claims describe a division of work. Sybill gathers and unifies the context from calls, emails and CRM records. Claude does the reasoning when a user puts a question to it. These descriptions are the listing's own account of the product.